# How to Validate a Claude Code Plugin Settings File in Bash

Claude Code plugins can keep configuration in `.claude/plugin-name.local.md`, a markdown file whose settings sit in YAML frontmatter between two `---` lines. The plugin-settings skill of the plugin-dev toolkit (repository anthropics/claude-plugins-official) includes a parsing guide with four checks for such files. Each failing check writes a message to stderr with `>&2` and stops the script with `exit 1`.

**Step 1: confirm the file exists and is readable.**

```bash
FILE=".claude/my-plugin.local.md"

if [[ ! -f "$FILE" ]]; then
  echo "Settings file not found" >&2
  exit 1
fi

if [[ ! -r "$FILE" ]]; then
  echo "Settings file not readable" >&2
  exit 1
fi
```

**Step 2: count the frontmatter markers.** A file with fewer than two `---` lines is rejected.

```bash
MARKER_COUNT=$(grep -c '^---$' "$FILE" 2>/dev/null || echo "0")

if [[ $MARKER_COUNT -lt 2 ]]; then
  echo "Invalid settings file: missing frontmatter markers" >&2
  exit 1
fi
```

**Step 3: check fields that allow only certain words.** With the frontmatter text held in `FRONTMATTER`, a `case` statement lists the accepted values, and the `*)` branch catches everything else. The guide's example field is `mode`.

```bash
MODE=$(echo "$FRONTMATTER" | grep '^mode:' | sed 's/mode: *//')

case "$MODE" in
  strict|standard|lenient)
    # Valid mode
    ;;
  *)
    echo "Invalid mode: $MODE (must be strict, standard, or lenient)" >&2
    exit 1
    ;;
esac
```

**Step 4: check numeric fields twice.** The first test proves that the value consists of digits, and the second tests its bounds. In the guide's example, `max_size` must lie between 1 and 10000000.

```bash
MAX_SIZE=$(echo "$FRONTMATTER" | grep '^max_size:' | sed 's/max_size: *//')

if ! [[ "$MAX_SIZE" =~ ^[0-9]+$ ]]; then
  echo "max_size must be a number" >&2
  exit 1
fi

if [[ $MAX_SIZE -lt 1 ]] || [[ $MAX_SIZE -gt 10000000 ]]; then
  echo "max_size out of range (1-10000000)" >&2
  exit 1
fi
```